An HR-records team wants to tidy up before a long weekend. The developer plans to cancel the old certificate signer on Friday evening and update the last server on Tuesday, trusting that it will keep working for a few days.

It won't. On a Claude Enterprise MCP tunnel, revoking a certificate authority (CA) takes effect at once. Any install that still uses the revoked CA begins failing requests immediately, with no overlap window. Two things bring it back: an Owner adds that CA to the tunnel again, or you replace the CA on the install.

The safe order for the HR tool is therefore to move every install onto the new CA, confirm the tunnel with a tool call, and only then ask an Owner to revoke the old CA under **Certificates**.